Stable restarts depend on keeping OAuth tokens and state persisted, and version upgrades are to be handled with a workflow that combines the changelog and TypeDoc. These two recommendations cover the operating and upgrading stage of an app built on Zoom Rivet. They come from the rivet-sdk skill, which ships in the partner-built Zoom plugin for Claude in the anthropics/knowledge-work-plugins repository.